Hana, a data analyst, is writing her first extension for Claude Code with five slash commands and wonders whether to design an elaborate folder tree up front. The `component-patterns.md` reference in the plugin-structure skill of the plugin-dev plugin, found in the anthropics/claude-plugins-official repository on GitHub, advises against that.

Its organization advice is to start simple with a flat structure, meaning one directory holding all the files, and to reorganize when the need arises. The reference suggests a flat layout for 5-15 commands and notes it needs no configuration:

```
commands/
├── build.md
├── test.md
├── deploy.md
├── review.md
└── docs.md
```

Two further recommendations apply as Hana's plugin grows: keep related components together, and separate concerns by not mixing unrelated functionality.